**The four reviewers of `/code-review` compared**

Anthropic's code-review plugin, found in the anthropics/claude-plugins-official repository, splits the review stage of its `/code-review` command among 4 agents launched in parallel. CLAUDE.md here means the repository's guideline files.

| Agent | Model | Task | Boundary |
|---|---|---|---|
| 1 and 2 | sonnet | Audit the changes for CLAUDE.md compliance | A file is judged only against CLAUDE.md files that share a file path with it or its parents |
| 3 | Opus | Scan for obvious, significant bugs | The diff alone, without reading extra context |
| 4 | Opus | Look for problems in the introduced code, such as security issues or incorrect logic | The changed code only |

Agent 3 has the most detailed restrictions. It ignores nitpicks and likely false positives, and it may not flag anything that it cannot validate without looking outside the git diff. Agent 4 is described by the kinds of problem it seeks, and it stays within the code the pull request changed.

Several things are common to all four. Each is told the pull request's title and description, which supply context on the author's intent. Each returns a list of issues, with a description and the reason for flagging, for example "CLAUDE.md adherence" or "bug".

They also share one bar, which the command calls high signal. An issue qualifies when the code will fail to compile or parse, when it will definitely produce wrong results regardless of inputs, or when a CLAUDE.md violation is clear enough that the exact rule can be quoted. Style or quality concerns, subjective suggestions and problems that depend on specific inputs or state fall below that bar.